The `anthropic-user-profile-id` header names the customer that a Claude API request is for. With Linked billing (beta), your back end sends every request for a customer as your operator service account and puts that customer's user profile ID in this header. The request then counts in the profile's usage, no matter who pays. The SDK writes the header from its user profile parameter, which in Python is `user_profile_id`:

```python
message = client.messages.create(
    model="claude-opus-5-6",
    max_tokens=1024,
    messages=[{"role": "user", "content": "Hello, Claude"}],
    user_profile_id="uprof_01HV9Z",
)
```